A worker that fetches resources one by one from the Compliance API needs a rule for dropping items, so that it does not keep retrying something that is gone. The signal is an error message that names the resource, which most often indicates a deletion or a resource that never existed, and the item can usually be removed from the queue. That message arrives with status 404 Not Found. A few 404s carry a different meaning, so the rule has exceptions.